**Why `./data` is unreliable in an MCP client config**

A relative path like `./data` resolves from the folder where the command is run when a Model Context Protocol (MCP) server is tested on the command line. Under Claude Desktop or another stdio-based MCP client it is unreliable, so write absolute paths in configuration and `.env` files, as in this `claude_desktop_config.json`:

```json
{
  "mcpServers": {
    "filesystem": {
      "command": "npx",
      "args": ["-y", "@modelcontextprotocol/server-filesystem@2.4.1", "/Users/username/data"]
    }
  }
}
```

The cause is the working directory: the client could have been started from anywhere, so a server launched through its config may get an undefined one, like `/` on macOS.